After a test message, the bucket that a film-production company supplied to its script-breakdown vendor is still empty. The vendor sent the test from its usual Google Cloud project, the one where it saved its own bucket.

That project is the wrong sender. Under Enterprise Frontier Safeguards (EFS, in beta) on Claude Models on Google Cloud (Google managed), an end customer who holds their own key and bucket must not be served from the project where the platform saved its bucket. The vendor asks its Anthropic account team to set up the Google Cloud projects that send this customer's Messages API requests. Those projects must have no EFS bucket set, and no other organization can use them for EFS. If either condition is broken, the requests might fail, or the end customer's data might never reach their bucket.